**The visual token formula for images in the Claude API**

The visual token formula, `⌈width / 28⌉ × ⌈height / 28⌉`, gives what an image costs against a Claude model's visual token budget. Each dimension is divided by 28 and rounded up separately, so a partial patch at an edge counts as a whole one. An A4 page scanned at 130 DPI measures 1075×1520 px, which rounds up to 39 and 55 patches, for 2,145 tokens. In Python:

```python
import math


def count_image_tokens(width: int, height: int) -> int:
    """Visual tokens consumed by an image: one token for each 28x28 pixel patch."""
    return math.ceil(width / 28) * math.ceil(height / 28)
```